CodeRabbit's working thesis has two parts: planning quality determines output quality, and the cheaper code generation gets, the more expensive it becomes to move in the wrong direction. The AI code review company acted on this thesis by using Claude to design and build an agent orchestration system that runs a structured planning phase before any code is generated. Anthropic described the thesis in an article dated May 27, 2026.